Prefetch and bigger pages were each measured against a baseline of Opus 5.5 at medium effort in the Claude Cookbook's November 2026 latency eval. Prefetch, where code runs the known first lookups before the agent loop, reduced calls per task from 3.5 to 2.4 and cut p50 (median) latency by 13%. Bigger pages, which doubled the rows or lines each lookup returned, moved calls from 3.5 to 3.3 and cut p50 by 10%. Neither lever significantly changed accuracy or p90, the 90th-percentile latency. Results may not replicate, because latency shifts with service conditions.